`claude -p` runs Claude Code non-interactively, which suits CI, pre-commit hooks, and batch processing. It accepts input piped from another command. In this example, the 20 most recent commits, one line each, are passed to Claude along with a prompt asking for a summary:

```bash
git log --oneline -20 | claude -p "summarize these recent commits"
```